Growers text their harvest counts to a farm co-op's Ruby app. Its developer requests schema-shaped replies from Claude Opus 5.6, then cuts the JSON out of the printed response object with string slicing.

That slicing is unnecessary. Structured outputs, the Claude API feature that makes a response follow a JSON schema, deliver the JSON as the text of a content block. In the Claude Ruby SDK, after sending a raw schema in `output_config`, he searches `response.content` for the block whose type is the symbol `:text` and hands its text to `JSON.parse`.

```ruby
text = response.content.find { it.type == :text }.text
report = JSON.parse(text)
puts report["crop"]
```

Here `response` is the return value of `client.messages.create`, and `crop` is a required string in his schema. The parsed hash has string keys, so he writes `report["crop"]`. A contact-extraction schema prints the same way, as `{"name" => "John Smith", ...}`.